**No cloud reseller, just the Claude API. What can I trace from the client?**

*I'm new to all this and call Anthropic directly from a small backend. I'd like to know what's covered before I wire up an exporter.*

On the Claude API, OpenTelemetry tracing in the Anthropic SDK has the status Available for two APIs: the Messages API and Managed Agents. Both entries cover all models.

For a Messages call, the SDK emits a span for the request inside your application, and your OpenTelemetry exporter sends it to your observability platform. For Managed Agents, the SDK traces the requests your code sends, such as session events. The session itself and the agent's work in it, including its model requests, fall under API tracing, which you set up separately.